**Getting someone working after credits run out**

A person on a self-managed seat tier in Claude for government has requests refused once the billing account, the pool that pays for that usage, has no balance left. Credit is added by Anthropic, with funding arranged by tenant administrators, but the person can also be restored to work by a change of tier. The fix is to move them to an Anthropic-managed seat tier, where people keep working through an empty balance.